`time_bucket_width` affects more than row layout in Claude Platform's Usage and Cost Analytics API (beta); it also determines how the range is rounded. When it is set, `starting_at` and `ending_at` both round down to a UTC bucket boundary. When it is omitted, both round down to the hour. An end time of 18:45 UTC thus becomes 18:00 in an unbucketed read and that day's UTC midnight in a `1d` read. To compare a `1d` read with another, place both ends on UTC midnight, which neither read shifts.